**`managedMcpServers` entry after the Salesforce beta**

`managedMcpServers` is the managed configuration or bootstrap key where Claude Desktop's admin-defined MCP servers are listed. Moving from the Salesforce beta means replacing the `headless-360` URL and inserting the new Consumer Key as `clientId`:

```json
{
  "name": "salesforce",
  "transport": "http",
  "url": "https://api.salesforce.com/platform/mcp/v1/platform/headless",
  "oauth": {
    "clientId": "YOUR_CONSUMER_KEY",
    "authorizationServer": ["https://login.salesforce.com"],
    "callbackHost": "localhost"
  }
}
```

The name must be exactly `salesforce`, because Claude Desktop matches the entry by name to the server that the plugin defines. Sandbox orgs use `https://api.salesforce.com/platform/mcp/v1/sandbox/platform/headless` and the sandbox's login URL as the authorization server.